Twenty-four hours, counted from the most recent use, is the longest a compiled tool schema stays in the Claude API's cache. That cache does not sit with prompts and responses, because the API holds compiled schemas apart from message content. The schemas in question come from strict tool use, which a developer enables by putting `strict: true` on a tool definition to have Claude's tool inputs match the `input_schema`.